Someone running a three-person bookkeeping firm has a one-page job post and worries that asking Claude to update it will return three pages of sections she never requested.

The job-post-builder skill in Anthropic's Small Business plugin addresses this with a merge step, its procedure for comparing a user's existing document with the skill's reference file for that kind of document. The procedure has four steps:

1. Map the existing document's sections against the matching reference file.
2. Identify what the reference has that the user's version does not.
3. Surface the gaps in one question before writing.
4. Add the missing components only if the user confirms.

The skill adds the instruction "Never silently expand their format." The bookkeeper gets a single question listing what her post lacks. If she declines, Claude keeps to her current format, and the same procedure applies to an existing interview guide or offer letter.